**Leading an MCP group without being a Maintainer**

A contributor who wants to lead a working group or an interest group in the Model Context Protocol (MCP) project does not have to become a Maintainer first. Member status is the ladder rank required, and the leadership work is credited if that person later seeks the Maintainer role. The leader of a working group is called the WG Lead, and the equivalent position in an interest group is the IG Facilitator.